Limiting each credential to what it must do is the reason to split Anthropic's Terraform provider in two when organization resources and Managed Agents resources share one Claude API configuration. One block takes the organization-level access. The other is the default block, which has no alias and picks up any resource written without a `provider` line. Because the default block follows the active `ant` profile when you work at a terminal, that profile should be a workspace login. The command that activates it is `ant profile activate default`; someone lacking a `default` profile runs `ant auth login --profile default`.